A ceramics marketplace has a working product-description generator on Claude in Amazon Bedrock (`bedrock-mantle`). To add an agent that cleans up seller listings, the developer reuses the same client object, token and model name, and gets nowhere.

None of those three carry over to Claude Managed Agents on Amazon Bedrock (beta). The SDK calls it through a different client from the `bedrock-mantle` one, and the bearer tokens and model IDs of `bedrock-mantle` don't work with it. Requests are signed with AWS credentials instead, and an agent's model is an inference profile ID such as `us.anthropic.claude-sonnet-5-5`.

There is no extra library to add, because the same SDK packages include the client. Since the marketplace already has the SDK, the developer upgrades it with the package manager; a new project would install the latest version. In Python the client is `AnthropicBedrock`.